**`thread_unsupported_request` and the breakpoint cap**

`thread_unsupported_request` is the code of the 400 error that the Claude Messages API returns when a request with `thread` (message threads, beta header `message-threads-2026-08-12`) carries one `cache_control` breakpoint too many. The maximum is 4. The count includes the top-level `cache_control` as one, and it includes any breakpoints on the create request's `system` and `tools`, which count again on every continue request. Breakpoints on messages that the thread stored earlier are left out of the count.